Technicians using an elevator-maintenance app photograph control-panel displays and wiring labels on site. Today the app makes them retype what the photo shows into a text box before it asks Claude for help, which is slow with gloves on and invites typos.

Vision, a feature of Claude Platform, lets the app skip the retyping. With vision, Claude can read and analyze images that the developer sends to it. The app passes along the technician's photo together with a written question, such as which label matches the displayed fault.

Model choice does not block this: all current models, namely Claude Fable 5.2, Claude Opus 5.6, Claude Sonnet 5.6 and Claude Haiku 5.5, accept text and image input. Their output is text, so the technician gets a written answer about the picture.